# How to Turn On US-Only Inference for a Claude Enterprise Organization

US-only inference keeps inference, the model processing that produces Claude's responses, on servers in the United States. These steps apply to organizations on a usage-based Claude Enterprise plan.

**Check your role first.** You can change the setting if you are one of the following:

- a Primary Owner
- an Owner
- a member with a custom role whose Privacy permission is set to "Can manage"

If your Privacy permission is "Can view", you can see the setting, but someone in one of the roles above has to change it.

**Know what happens to the bill.** Your seat fees stay the same. The increased cost falls on usage only, as a 1.1x rate on Claude Opus 4.6, Claude Sonnet 4.6, and later models.

**Make the change.**

1. Find **US-only inference**.
2. Turn on the toggle.

The change covers your entire organization. It should take effect instantly, although there may be some delay depending on which of the Claude apps a person is using.

**When there is nothing to turn on.** Some organizations will find the toggle already on and unchangeable. This happens if the organization previously opted out of global routing, or if its contract contains US-only inference requirements. In that case the existing pricing terms remain in force, and the account team is the right contact for questions.